# Client tools in the Claude API: definition, call and result

A client tool is a function that the developer's own code runs on Claude's behalf. Server tools are a separate type, each with its own behavior. Client tools are declared in the `tools` array of a request, and the beta token counting endpoint, `POST /v1/messages/count_tokens`, accepts that array too.

Three fields make up a definition. `name` identifies the tool. `description` is optional, though strongly recommended. `input_schema` is a JSON schema (draft 2020-12) describing the shape of the `input` that the model will produce when it uses the tool.

```json
{
  "name": "get_stock_price",
  "description": "Get the current stock price for a given ticker symbol.",
  "input_schema": {
    "type": "object",
    "properties": {
      "ticker": {
        "type": "string",
        "description": "The stock ticker symbol, e.g. AAPL for Apple Inc."
      }
    },
    "required": ["ticker"]
  }
}
```

Given this definition and the question "What's the S&P 500 at today?", a generated response might hold a `tool_use` content block, which carries `type`, `id`, `name` and `input`:

```json
{
  "type": "tool_use",
  "id": "toolu_01D7FLrfh4GYq7yT1ULFeyMV",
  "name": "get_stock_price",
  "input": { "ticker": "^GSPC" }
}
```

The application then runs `get_stock_price` with that input. To report the outcome, it sends a `tool_result` block in a later `user` message, copying the `id` of the call into `tool_use_id`:

```json
{
  "type": "tool_result",
  "tool_use_id": "toolu_01D7FLrfh4GYq7yT1ULFeyMV",
  "content": "259.75 USD"
}
```

Running client-side tools and functions is one purpose of this mechanism. A more general one is getting the model to produce a particular JSON structure of output.